**Foundry SDK in the anthropic-sdk-typescript repository**

The Foundry SDK was added to the Anthropic TypeScript SDK repository, `anthropics/anthropic-sdk-typescript`, in version 0.70.0. That version was released on 2025-11-18, and the Foundry SDK was its one listed feature. It fell between version 0.69.0 (2025-11-14), which added the structured outputs beta, and version 0.71.0 (2025-11-24), which added Claude Opus 4.5.